A construction firm's operations director has four colleagues lined up to interview project manager candidates. Nobody knows who should cover which topic, and he wonders what he would actually receive if he asked Claude to prepare the process.

With Anthropic's human-resources plugin from the GitHub repository anthropics/knowledge-work-plugins, the interview-prep skill tells Claude to output a complete interview kit with four parts. The panel assignment states who interviews for what. The question bank is organized by competency, meaning a key ability for the role such as leadership or technical skills. The scoring rubric supports rating each competency on a 1-4 scale. The debrief template gives interviewers a structured format to share findings and make a decision.

The panel assignment answers the director's immediate question about dividing topics. He can request the kit with a phrase such as "interview plan for" a project manager.